**Q: Halfway through an agent session I'd like to fix a typo in the user's first message before the next Claude Haiku 5.5 call. Harmless?**

Not if you send thinking blocks back. On Claude Haiku 5.5, changing earlier turns invalidates the thinking blocks, which are the `thinking` content blocks the model returned in previous responses. This is a breaking change from Claude Haiku 4.5. An application that includes those blocks in later requests should keep the conversation append-only, meaning new turns go on the end and existing turns stay exactly as they were. So leave the typo where it is, and if the correction matters, state it in a new user turn at the end of `messages`.